Working with line key positions and settings in Zoom Phone involves three endpoints. Getting the position and settings information needs `phone:read:line_keys`, changing it in a batch needs `phone:update:line_keys`, and removing a line key setting needs `phone:delete:line_keys`. All three granular OAuth scopes are listed in three forms: without a suffix, ending in `:admin`, and ending in `:master`. The partner-built Zoom plugin in anthropics/knowledge-work-plugins groups these endpoints as the Line Keys APIs in its file `skills/oauth/references/granular-scopes.md`.